**Rate and time limits shared by `validate_repository` and `validate_archive`**

`validate_archive` and `validate_repository`, the marketplace checks in the Claude Enterprise Plugins API, draw on one allowance: 10 validations a minute for each organization, counted across both endpoints. Every validation also counts as a read for rate limiting. A single run may last as long as 120 seconds, so configure the client's timeout well above that figure. When the work is not finished within 120 seconds, the report carries `manifest_error_code: "marketplace_validate_deadline_exceeded"`.